`api_actor` is the kind of `created_by` value to look for when you test ownership in the Claude Platform Plugins API. A plugin or a version is yours if its `created_by` is an `api_actor` whose `api_key_id` is that of your key. To learn the ID, read it on an earlier upload made with the same key. If you do not know the ID, or several runs share the key, also compare `release_notes`.